Two Claude Tag messages in a Slack group DM point to admin choices. "Claude is disabled in this channel." means an admin turned Claude off for the workspace, so ask the admin about turning it on. "This workspace only lets people with a connected Claude account work with me." is a notice only the sender can see. It means an admin restricted who can use Claude. Connect a Claude account, then send the message again.